**Our dev workload on AWS doesn't match the federation rule we wrote for production. Should I shorten the prefix until both fit?**

Leave the production rule as it is and create another one for development. With Workload Identity Federation (WIF) to the Claude API, a federation rule decides which identity tokens can be exchanged for an Anthropic token, so a looser `subject_prefix` lets more identities through. Production, staging and development should each get a distinct rule, and each rule's `match` block should be the narrowest that fits its workload.

For an IAM role, that means the full ARN, `arn:aws:iam::<account>:role/<role-name>`, with no trailing `*`. For an EKS pod using a projected token, it means the exact `system:serviceaccount:<namespace>:<name>` value.